**Design note: why AI products add citations and verification features**

*Background.* Generative AI resembles an extremely sophisticated autocomplete more than it resembles a search engine. It builds a response word by word from what tends to come next, a property named Next Token Prediction. Claude Academy's AI Capabilities and Limitations course stresses that fluency and hallucination (fabricated content) both come from this one property.

*Where the weakness appears.* The course names a limitation zone with two parts. The first is novel or sparse territory, away from the patterns that the model has seen many times. The second is any task whose success depends on telling what is "true" from what only "sounds true." A request to cite sources or give exact figures is a task of the second kind.

*Mitigations.* Four kinds of product feature exist specifically to address this limitation: citations, uncertainty signaling, constrained generation and generator-verifier loops (also called the generator-verifier pattern). The course describes their purpose as pushing the limitation further out, and it classes them as mitigations.

*An example in Claude.* Research mode in Claude is a tool with citations enabled. A user who asks it for specific facts has sources to check those facts against. The course suggests measuring the effect directly: ask an AI for five checkable specifics in a field you know well, score the answer out of five, then repeat the request in a citation-enabled tool such as Research mode and score it again. Comparing the two scores shows whether having sources to check made a difference.